# Worked example: tracing a Qt5 library through a Zoom Video SDK build on Linux

Consider a developer starting a Linux project on the Zoom Video SDK with the Qt5 dependencies guide from the partner-built Zoom plugin (in Anthropic's knowledge-work-plugins GitHub repository). Following one library, Qt5Core, shows how the guide's setup connects to its CMake configuration.

The setup has four steps, and Qt5Core is affected by each one:

1. **Extract the SDK.** The bundled copy of the library is unpacked along with the rest of the SDK.
2. **Copy the bundled Qt5 libraries.** `libQt5Core.so.5` lands in the SDK library directory, `lib/zoom_video_sdk`.
3. **Create unversioned symlinks.** A link without the version suffix appears: `libQt5Core.so -> libQt5Core.so.5`.
4. **Set the library path.** The directory that holds the library is added to the path.

Next the developer edits CMakeLists.txt to name that directory and link the libraries:

```cmake
link_directories(${CMAKE_SOURCE_DIR}/lib/zoom_video_sdk)

target_link_libraries(${PROJECT_NAME}
    videosdk
    Qt5Core Qt5Gui Qt5Network Qt5Qml Qt5Quick
)
```

Apart from `videosdk`, every name in that list corresponds to one of the five Qt5 files that the SDK requires:

| Name in CMake | Required library file |
|---|---|
| `Qt5Core` | libQt5Core.so.5 |
| `Qt5Gui` | libQt5Gui.so.5 |
| `Qt5Network` | libQt5Network.so.5 |
| `Qt5Qml` | libQt5Qml.so.5 |
| `Qt5Quick` | libQt5Quick.so.5 |

The other four libraries go through the same four setup steps as Qt5Core and are linked in the same `target_link_libraries` call.